The authorization URL in the PKCE (Proof Key for Code Exchange) example of the Zoom plugin's zoom-oauth skill points at `https://zoom.us/oauth/authorize` and carries five parameters: `response_type=code`, `client_id`, `redirect_uri`, `code_challenge` and `code_challenge_method=S256`. Here `pkce` is an object holding the generated `verifier` and its SHA-256 `challenge`:

```javascript
const authUrl = `https://zoom.us/oauth/authorize?` +
  `response_type=code&` +
  `client_id=${CLIENT_ID}&` +
  `redirect_uri=${REDIRECT_URI}&` +
  `code_challenge=${pkce.challenge}&` +
  `code_challenge_method=S256`;

// Store pkce.verifier in session for callback
```

As the comment says, the verifier is kept in the session for the callback.